How an organization's data is actually used can be seen in the real SQL queries written against it. Surfacing those queries for AI agents is a function of the MCP server behind DataHub, a plugin in the Claude marketplace. On the SQL side, the tools that DataHub lists for this server include `get_dataset_queries` and `draft_sql_for_tables`.